Mei and Oskar use the same Claude Code entry to protect their `gh` token file. On Oskar's Linux workstation, sandboxed commands open the file and find a placeholder. On Mei's MacBook, the file cannot be read at all, and she suspects a typo.

The difference is by platform. In `sandbox.credentials.files`, `"mode": "deny"` blocks reads of the path inside the sandbox. With `"mode": "mask"`, sandboxed commands on Linux and WSL2 read a sentinel copy, meaning a stand-in for the real content, and the sandbox proxy substitutes the real value on outbound requests.

macOS gets no such copy, and a masked file is unreadable inside the sandbox. With filesystem isolation on, Claude Code applies the `mask` entry as `deny` before the optional `extract` or `decode` fields run, so tuning those fields will not make the file readable on Mei's machine.